Chains such as "planner hands off to researcher, researcher hands off to fetcher" cannot be built inside a Claude Managed Agents (beta) multiagent session. The second handoff would be a depth greater than 1, which is rejected as a validation error. Both the researcher and the fetcher can instead sit directly on the planner's roster, one level down. The rule behind this is that delegation belongs solely to the session's coordinator.